**The nested task example in SEP-1686**

The nested task example in SEP-1686, a Model Context Protocol (MCP) proposal created 2025-10-20, illustrated future work rather than the accepted design. The client polled the parent task with `tasks/get` and found a `childTasks` list, started each subtask with `tools/call` and task metadata in `_meta`, and polled each child. After the parent reported `completed`, it called `tasks/result`. Selected client requests, in non-normative pseudocode:

```text
tasks/get (taskId: "deploy-123")
tools/call "run_build"
  _meta: {taskId: "build-456", parentTaskId: "deploy-123"}
tasks/get (taskId: "build-456")
tasks/get (taskId: "deploy-123")
tasks/result (taskId: "deploy-123")
```

The proposal is a historical record, and the current MCP specification is authoritative.